A car-rental company is rolling out one Claude feature across four services: read a customer's damage report and return fields in a fixed JSON layout. The services are written in C#, Go, Java and TypeScript, and the lead engineer wants to know how much the code will differ.

Structured outputs on the Claude API fit here. Each request carries a plain JSON schema, and Claude's response follows it. In Anthropic's raw-schema examples, three of the four languages share a recipe: make a normal Messages create call, locate the text content block, and decode the string yourself.

- C#: `JsonSerializer.Deserialize`
- Go: `json.Unmarshal`
- Java: Jackson's `ObjectMapper.readTree`

TypeScript takes a shorter path. Its example calls `client.messages.parse()`, and the finished object is waiting in `response.parsed_output`, with no manual decoding step. In every language, set `additionalProperties` to `false` on each object in the schema.